**Q: I've got an identifier for one specific call in Zoom Phone and I want that record alone, not a whole list. What are my options?**

Four GET endpoints in the Zoom Phone API fetch an individual record, each with its own path parameter:

- `/phone/call_history/{callHistoryUuid}` gets call history. Its operation ID is `getCallPath`, which does not mention history.
- `/phone/call_history_detail/{callHistoryId}` gets call history detail (`getCallHistoryDetail`).
- `/phone/call_logs/{callLogId}` gets call log details (`getCallLogDetails`).
- `/phone/call_element/{callElementId}` gets a call element (`getCallElement`).

All four appear under the Call Logs tag in the Phone API reference of the partner-built Zoom plugin in Anthropic's knowledge-work-plugins repository. The first takes `callHistoryUuid` and the second takes `callHistoryId`, so the two history lookups name their parameters differently.